**A working button script with three status messages**

Lena, a freelance developer, has a shopping list MCP App rendering in Claude. She needs a button that asks Claude for dinner plans and a line of text that tells the shopper what happened.

This TypeScript goes in the script of the view, one rendered instance of the app's UI. The view's HTML needs `<button id="plan">` and an element with `id="status"`.

```ts
import { App } from "@modelcontextprotocol/ext-apps";

const app = new App({ name: "Shopping list", version: "1.0.0" });
await app.connect();

const button = document.querySelector("#plan");
const status = document.querySelector("#status");

button?.addEventListener("click", async () => {
  let message = "Continue in the conversation.";
  try {
    const { isError } = await app.sendMessage({
      role: "user",
      content: [
        { type: "text", text: "Plan three dinners from this shopping list: milk, eggs, rice, and spinach." }
      ]
    });
    if (isError) {
      message = "Claude didn't take the request.";
    }
  } catch {
    message = "The request couldn't be confirmed.";
  }
  if (status) {
    status.textContent = message;
  }
});
```

The handler covers three outcomes of `app.sendMessage`. A result with no error shows "Continue in the conversation." A result with `isError` shows "Claude didn't take the request." A rejected promise is caught and shows "The request couldn't be confirmed."